**Why a Homebrew copy of Claude Code falls behind**

Claude Code installed through Homebrew stays at its installed version until the user upgrades it, since this method has no automatic updates. That holds even for the cask that follows the latest channel. To bring in current features and security fixes, first recall which of the two casks is on the machine. If it is `claude-code@latest`, run `brew upgrade claude-code@latest`. If it is the stable `claude-code` cask, the command is `brew upgrade claude-code`.